**Three reasons an agent pauses, one event that reports them**

Before replying to a quiet Claude Managed Agents session, a client needs to know what the agent is waiting for. A new `user.message` suits an agent awaiting input to continue. An agent blocked on a tool call needs a `user.tool_confirmation` or a `user.custom_tool_result` instead. A third possibility is that spending hit the session's budget cap and the session paused. All of these arrive as `session.status_idle`, and the `stop_reason` on that event gives more information about which one applies.